Establishing that a customer is eligible under the Enterprise Frontier Safeguards (EFS) terms, and holding the records those terms call for, are duties of the platform that onboards the customer. Those records might be audited by Anthropic. The duties come due at a specific moment: marking the customer's user profile as eligible, since that action tells Anthropic the eligibility work was done as required and the records are in the platform's hands.